**Q: If I give Anthropic's deal-sourcing skill my criteria, it'll find companies and send the emails on its own, right?**

No. The deal-sourcing skill in anthropics/financial-services keeps the user in control at several points. It tells Claude to always present the shortlist of target companies for user review before drafting any emails. It also says "Never send emails without explicit user approval", and its example interaction ends with Claude presenting the drafts for review before sending. One more check applies earlier: if the user's firm intro or investment criteria aren't clear, Claude is told to ask before drafting.